**Q: I'm designing the approval page that admins land on after clicking Connect in Claude. What does it need to say, and who's allowed to approve?**

For express admin setup in Enterprise Managed Auth (Claude connectors, Team and Enterprise plans), the consent screen has four requirements. It names the workspace. It says what approval turns on. It states that approval replaces any current trusted issuers, the parties whose identity assertions the workspace accepts. And it lets only that workspace's administrators approve.

The replacement notice is there because your setup endpoint stores the issuer Claude sends as the workspace's only trusted issuer.